**One of our managed laptops started following another organization's Claude Desktop settings after a user signed in to Claude.ai. Shouldn't our MDM profile have won?**

Not automatically. Without `disableDeploymentModeChooser`, a user on a third-party (3P) deployment can sign in to Claude.ai with an organization that configures Claude Desktop in the Admin Console. The device then mostly follows that organization's configuration, at later launches too.

Setting `disableDeploymentModeChooser` (since version 1.3834.0) in the MDM profile keeps that profile in charge. A value sent only by the bootstrap server does not have this effect. To allow the move for certain organizations only, put `forceLoginOrgUUID` in the profile, which limits it to those it lists.

Adding `disableDeploymentModeChooser` to a profile of only app-behavior keys makes that profile the device's whole configuration.